# Questions Owners ask about Claude Enterprise MCP tunnel connect tokens

**Why does a connect token need replacing?**
The tunnel client, part of the tunnel stack that your team installs, loads the connect token when it starts and drops its connection shortly after the token expires. Replacement means moving every install to a new token and only then revoking the old one.

**Who creates the new token, and where?**
Someone with the Owner or Primary Owner role does it in claude.ai. Open **Organization settings > Tunnels** at https://claude.ai/admin-settings/tunnels, go to the page for the tunnel, and use the **Connect tokens** section.

**What should the token be called?**
Every token requires a name of its own. Including the date avoids reusing the name of the token being replaced.

**The tunnel's page has no Connect tokens section. What does that mean?**
It marks a research preview tunnel. A **Beta** badge or **Beta token** on the page indicates the same thing. For one of these tunnels, read "Upgrading from research preview" before attempting a replacement.

**Someone exposed the token. Is the normal replacement the right response?**
No. A leak is handled by the procedure for responding to a leaked credential, which takes the place of routine replacement.

**Does that change if the leaked token belongs to a research preview tunnel?**
It does not. The leaked-credential procedure applies to research preview tunnels as well, so a leak on a tunnel showing a **Beta** badge is still treated as a leak.